**Q: I already benchmarked every effort level on Claude Fable 5 and picked a winner. `high` is `high`, so I can carry that choice over to Claude Fable 5.1, right?**

That assumption doesn't hold. Effort is the setting that trades off intelligence, latency and cost, and its level names don't correspond to the same amount of thinking from one model to another. A level called `high` on Claude Fable 5 can therefore mean a different amount of thinking on Claude Fable 5.1. Re-run the sweep on Claude Fable 5.1: start at the default, `high`, then test `low`, `medium`, `xhigh` and `max` against your own evals. Choose the level from those new results instead of reusing the Claude Fable 5 pick.